**Credential A in my Claude Tag Bundle was supposed to get the same hosts and paths that credential B has. The update got a 409. Is A half-changed now, and do I still need it?**

A still has its old hosts and paths. When the Claude Tag API (beta, Claude Enterprise only) refuses an update with `credential_already_exists`, those values aren't changed on the credential you were updating.

Whether you keep A depends on your next step. If B has the same type and yours should replace it, update B with your secret and settings, with `null` for each unused optional field. You can then delete A. Read B first, using the ID in `error.details.credential_id`: it might hold another person's secret, which you can't restore.